The developer-enablement team at a telecom company wants a gallery of strong examples showing how colleagues work with Claude in Cowork and Claude Code. People paste excerpts into a chat channel today. An automated feed was shelved because the team builds only on interfaces that have left beta.

That objection no longer applies to these two products. On August 26, 2026, the Compliance API session endpoints, which retrieve session transcripts, came out of beta for Cowork and Claude Code sessions.

For sessions that run on users' machines, endpoints had been introduced on August 11, 2026, in beta for Claude Enterprise organizations, using a Compliance Access Key and the `read:compliance_user_data` scope:

```text
GET /v1/compliance/apps/sessions/local
GET /v1/compliance/apps/sessions/local/{session_id}/messages
```

The first lists sessions and the second returns a transcript. Claude Science and Claude for Microsoft 365 transcripts, added on August 26, were still in beta.